**Surely once the attribution line clears, the fix ships no matter what the eval says?**

That isn't the rule. A cleared attribution line, the `prefix_diff.py` line for one edit to earlier history, shows that your harness stopped making that edit, which is what preserved thinking on Claude API models such as Claude Fable 5.1 needs. For changes that affect behavior, you also re-run your quality eval if one exists. A fix that clears its line but moves the eval gets recorded and then reverted. The single exception is a change made for safety, which is still recorded but is not reverted. Because each fix is its own diff, the revert leaves your other fixes in place.